**When an MCP server must persist webhook subscriptions**

Keeping webhook subscriptions in memory is enough for a Model Context Protocol (MCP) server only while the lifetimes it grants are short. Once it grants long lifetimes, or none that expire, each subscription MUST be stored for as long as the grant lasts. An SDK SHOULD also reject a configuration that removes expiry when no durable storage has been connected. Both requirements appear in the non-normative server SDK guidance of SEP-3415 (Events Extension, 2026-10-05) and concern long or no-expiry webhook TTLs.